**Q: I'm auditing what our Claude Code sessions can reach behind the self-hosted Agent Proxy. I've gone through every Claude Tag bundle, so I assume the list is complete?**

Bundles aren't the only route, so two more items belong in the audit. First, an admin can add a connector or domain directly to Slack, a workspace, or a channel, and it then reaches Claude Tag sessions there with no bundle involved. Second, a connector whose access is set at **Everywhere**, under **Assign access** on the connector's page, also reaches other cloud sessions. Count both alongside your bundles, the named sets of connectors and allowed domains. The self-hosted Agent Proxy, which is in public beta and runs in your own network, doesn't refuse a host that a directly added connector or domain allows.